ASKI and Mikaii are parts of the broader AI platform at Wiz, a cloud security company: ASKI is its agentic platform and Mikaii is its assistant. According to Anthropic's customer story about Wiz, this AI platform is built on Claude models via Amazon Bedrock. The story describes the partnership with Anthropic as running across several layers, since the Wiz team also uses Claude Code for its engineering work.